**The pending list after a reconnect (Claude Managed Agents, beta)**

The pending list holds the calls that a client might still have to answer in a session with async tools. After collecting candidates from each thread's events, remove these four kinds:

1. Calls that have a result on the thread that made them.
2. Built-in or MCP calls that have a confirmation on that same thread.
3. Calls made by a `terminated` thread, which accepts no further input.
4. Calls made by an idle thread whose latest `session.thread_status_idle` event has `retries_exhausted`.